**Decision guide: toggle a connected app off, or disconnect it from Claude?**

Connecting an app such as Spotify or AllTrails gives Claude access to that app on your behalf. Claude offers two controls for limiting this access, and they differ in scope.

**Toggle the app off when you want it out of a single conversation.**

1. Click the "+" in the lower left of the chat.
2. Hover over Connectors.
3. Toggle the app off.

Claude won't use the app for that conversation. This control suits a chat in which the app isn't wanted, while you still plan to use it with Claude at other times.

**Disconnect the app when you want Claude's access to end entirely.**

1. Go to Customize > Connectors.
2. Find the app.
3. Disconnect it.

Claude stops accessing the app immediately, and you can take this step at any time.

| Goal | Where to go | Result |
|---|---|---|
| Exclude the app from one chat | "+" in the lower left, then Connectors | Claude won't use it in that conversation |
| Remove the app altogether | Customize > Connectors | Access stops immediately |

**What holds while an app stays connected.** Two protections apply without either action. Your data from the connected app isn't used to train Claude's models, and the app can't see your other conversations with Claude.